On a dog-grooming salon's booking screen, an animated paw should bounce while the assistant reshuffles appointments and rest when it's the receptionist's turn. The current trick is a thirty-second timer, which is usually wrong.

A Claude Managed Agents session, a stateful interaction with an agent, reports a status that covers this. `running` means the agent is actively doing work. `idle` means it has finished the current task and is awaiting input. When the receptionist sends another `user.message` event, the session moves from `idle` to `running`, then returns to `idle` when done. The paw bounces on `running` and rests on `idle`.

`idle` also appears when the agent is blocked on a `user.tool_confirmation` or `user.custom_tool_result`, or paused because the session budget cap was reached. The screen should read the attached `stop_reason` before inviting a new request.